**Which value is sent for a duplicated header**

Suppose `Authorization` is defined twice for a plugin's archive download. Claude Code transmits just one of the values, chosen by two rules. Across locations, the value on the plugin entry beats the value on the marketplace `url` source. Within one location, the value printed by the header-generating command, `headersHelper`, beats the one written in `headers`. Both the command and the option to set headers on a plugin entry in `marketplace.json` need Claude Code v2.1.238 or later.